**Q: I've split my PDF into chunks for a RAG setup with Claude on Vertex AI. What do I do with all these pieces now?**

The next step in a RAG (retrieval-augmented generation) pipeline is finding which chunks are most relevant to the user's question. Treat it as a search problem: you look through all your chunks and identify the ones that relate to what the user is asking about. Those chunks then go into the prompt for Claude together with the question. Suppose a user asks "How many bugs did engineers fix this year?" about a report. Your pipeline searches the report's chunks, picks the related ones, and builds a prompt that holds both the user's question and that report text. The most common way to run this search is semantic search.